Two colleagues at an online furniture store both want to use QuickDesign. Aiko works in a terminal all day and generates ad videos. Ben doesn't want to install anything and stays in his browser.

The QuickDesign skill places them on different paths. It treats the CLI / Claude Code surface, the `quickdesign` binary on the user's machine, as the canonical path for power users, where every existing skill rule applies as written. That suits Aiko. It describes the MCP path, a remote server at `https://app.quickdesign.io/api/mcp` added to claude.ai as a connector, as a strict subset of capabilities for users who can't or won't install the CLI. That suits Ben.

The skill quantifies the gap: the CLI covers all 25 tools, while Phase 1 MCP ships only 10. Anything that hits user credits, including image and video generation, is currently CLI-only.